The `platforms` module of the `anthropic` crate is where the Anthropic Rust SDK, currently in beta, keeps its cloud clients. Every cloud platform has a client of its own: Amazon Bedrock, Claude Platform on AWS, Claude Models on Google Cloud and Microsoft Foundry. Each client is gated by a Cargo feature, which is an optional part of the crate that you must switch on. After that, the platform's module is imported from `anthropic::platforms`. For Claude Models on Google Cloud (Google managed), the two steps are:

```bash
cargo add anthropic --features vertex
```

```rust
use anthropic::platforms::vertex;
```